A language-tutoring startup wrote a poller that remembers the newest Access Transparency event it saw and asks only for later ones. Sometimes an event with an earlier timestamp is listed afterward, and the poller skips it.

`axt-verify run` handles this case. It belongs to `axt-verify`, Anthropic's open-source verifier for the Access Transparency transparency log (beta), and it does not resume exactly where it stopped. Each run starts reading the Activity Feed 7 days, measured by `created_at`, before the newest event the previous run read. Events listed late or out of order are therefore still picked up.

The size of the window matters. The Activity Feed's delivery time is 2 business days, and the 7-day overlap is longer than that, so a late-arriving event still falls inside a later run's window. A team that needs a different duration can change it with the `--overlap` flag.